**Other objection grounds in `subpoena-triage`**

Besides scope, burden and privilege, the `subpoena-triage` skill in the litigation-legal plugin of Anthropic's claude-for-legal repository lists four further grounds for objecting to a subpoena. Confidentiality asks whether a protective order is needed. Duplication asks whether the requester already has the material from another party. Non-possession applies when the company does not have what is requested, and it should be documented with specificity. Improper service is checked against the service requirements of the rule researched for the forum.